Among the allowed labels for Claude Managed Agents (beta), "Claude Agent" is the one marked as preferred for dropdown menus. A partner listing the integration as an option in such a menu should favor it. Two similar-looking labels are prohibited: "Claude Code Agent" and "Claude Cowork Agent". Both contain the name of another Anthropic product, and the partner's product should not appear to be Claude Code or Claude Cowork.